**Q: Our LLM gateway serves Claude models under custom names, and Claude Code isn't sending the effort parameter to them. Can I force it, and will that break older models?**

You can force it with the environment variable `CLAUDE_CODE_ALWAYS_ENABLE_EFFORT`. Set to `1`, it makes Claude Code send the effort parameter with every request, even when it does not recognize the model ID as effort-capable. It is meant for routing through an LLM gateway or third-party provider that serves models under custom identifiers.

```bash
export CLAUDE_CODE_ALWAYS_ENABLE_EFFORT=1
claude
```

Models that reject the effort parameter at the API are still excluded so that requests do not fail. These include Claude Opus 4.1, Claude Sonnet 4.5, Claude Haiku 4.5, and earlier models.